The `cold-start-interview` skill in Anthropic's Commercial Counsel plugin (`commercial-legal`, repository anthropics/claude-for-legal) has Claude report every integration in one of three states. ✓ means connected and tested. ⚪ means configured but not verified; it applies when there is no way to probe the connection, and comes with a one-line how-to for confirming it in MCP (Model Context Protocol) settings. ✗ means not found, reported together with the manual fallback and how to connect. A user who adds a connector afterward can re-run the check:

```
/commercial-legal:cold-start-interview --check-integrations
```